**Our platform team just enabled the latest model on the gateway they run. Will self-hosted Claude Managed Agents notice, or is there a step on my side?**

There's a step on your side. When `inference.provider` is `gateway`, meaning model calls go to a model gateway that your organization runs, you add the model to `model_map` in the server's settings. Then restart the servers.

This is the same routine that applied to the models you already use. Under `gateway`, every model goes into `model_map`, whether it's older or newer than the server's release. One thing is different for a newer model, though it isn't specific to gateways: `system.message` events are off for it by default under any provider.